spec-settings is a skill in SpecSheriff, the Claude marketplace plugin for spec-anchored development. It shows and changes the settings that only an owner of the specification changes. The plugin's listing names three of them: the specification's approval status, its strict flag, and the extensions of the guidelines that the project has chosen.